Changing a lesson's context, a name or a number in the baseline file can leave older wording behind elsewhere in the teacher plan or student sheets. To catch it, Claude goes back through every document after editing `differentiation.json` and corrects any sentence that still refers to what was replaced. The instruction comes from Anthropic's `k12-lesson-differentiation` skill, which calls such leftovers stale prose and ranks them as the consistency failure seen most often.